An internal-tools developer, Renée, passes a short list of permitted tools in code and assumes it replaces the permission rules already stored in her repository's settings. During testing she finds the repository's rules are still in force.

That is how the Python Agent SDK combines them. Permission rules passed in the `allowed_tools` or `settings` options of `ClaudeAgentOptions` add to the rules in the user, project, and local settings files that get loaded:

```python
from claude_agent_sdk import ClaudeAgentOptions

options = ClaudeAgentOptions(
    setting_sources=["project"],
    allowed_tools=["Read", "Grep", "Glob"],
)
```

Here her three entries join the rules in `.claude/settings.json`. Single values work differently: for most of them, Claude Code takes the one in `settings` over those files. Renée should also expect managed policy settings to take precedence over most programmatic options, so a value set in her code may lose to them.